**Who Claude apps gateway is for**

Claude apps gateway, the self-hosted service between Claude Code clients and a model provider, is designed for organizations that must route inference through their own cloud provider or that prefer to. Meeting data residency requirements is one reason to do so. It is not the automatic choice for every company: where no such requirement exists and the organization wants other features, such as SCIM provisioning or Claude Code on web and mobile, Claude Enterprise may be a better fit.